A Priority Tier commitment on Claude Haiku 4.5 calls for its own planning when an organization migrates to Claude Haiku 5.5, because the newer model has no Priority Tier support. The code changes in the migration, such as the new model ID `claude-haiku-5-5`, don't address this. An organization with such a commitment must plan its capacity separately from those changes.